**Anthropic Trust Center and Transparency Hub**

The Anthropic Trust Center, at trust.anthropic.com, and the Transparency Hub, at anthropic.com/transparency, are the two places that the legal information for the Claude Science desktop app names for more on trust and safety. That desktop app has closed and Claude Science is now in Claude. Reporting a security vulnerability follows a separate route, a HackerOne submission form.